# Lost or raced refresh tokens in MCP Inspector scripts

If an authorization server issues single-use refresh tokens, a scripted MCP Inspector CLI call can, rarely, run into trouble with its saved login. One case is a pair of runs sharing a state file and competing for the token at the same moment. The other is a crash after a refresh succeeds but before the replacement token is saved. Authorizing again in the web Inspector fixes either one. The cause is that saved auth holds no expiry, so the refresh token is spent on each run of `--use-stored-auth`.